**`.claude/settings.local.json` allow rules in containers**

`.claude/settings.local.json` can hold allow rules for Claude Code. Claude Code 2.1.325 (November 13, 2026) added a condition for `-p` runs and SDK runs that take place in a worktree or submodule mounted into a container: in those runs, the file's allow rules apply only after the folder is trusted.